**Same file name in two command subfolders**

Two command files with identical names can sit in different subfolders of `commands/` because each command's name includes its subfolder; agents under `agents/` work the same way. That stops applying to a file or subfolder that the manifest names directly, so watch for clashes there: no two commands, two agents, or two skills may share a name. Skills, whether in `skills/` or a manifest-listed `skills` path, also need valid YAML frontmatter in `SKILL.md` giving a `name` and `description` free of XML tags like `<example>`. The Plugins API enforces these upload requirements for Claude Enterprise organizations.